Numbers Game – Square, the Claude marketplace plugin that lets accounting firms book Square sales and manage clients' Square invoices and subscriptions, lists ten tools for customers, invoices, orders and subscriptions. Customers have `square_search_customers` and `square_create_customer`. Invoices have `square_ar_aging`, `square_search_invoices`, `square_create_invoice` and `square_cancel_invoice`. Orders have `square_search_orders`. Subscriptions have `square_list_subscription_plans`, `square_list_subscriptions` and `square_cancel_subscription`.